**Finding out what happened to a vanished project**

A university IT group runs a nightly job that mirrors Claude project details into an internal catalog. Some IDs start failing, and the developer resorts to emailing staff to ask whether they removed anything.

The Compliance API offers a better record. When a project request returns 404 `not_found_error`, for example `No project is found with the provided id.`, reconcile the ID against the Activity Feed, the activity records listed at `GET /v1/compliance/activities`. Look for recent activities of two kinds:

- `claude_project_created`
- `claude_project_deleted`

This works because the Activity Feed keeps exposing a project's lifecycle events even after the project itself is gone. One gap remains: a project deleted by the organization's retention policy has no `claude_project_deleted` activity, so a missing deletion record does not settle the question.